To cut noise, a karaoke app's log pipeline discards any security sign-off event whose old and new values match. Weeks later, the team notices that automatic endings never reached the log.

The shortcut fails on the Activity Feed of Claude's Compliance API. For `org_security_control_attestation_updated` activities, which track attestations (recorded values for controls on the Security posture page), `status` equals `previous_status` on both `renewed` and `lapsed`. A `renewed` activity is a save with the same value. A `lapsed` activity is an automatic ending, and its `status` is the value that ended: `completed`, `accepted_risk` or `control_failed`.

The pipeline should branch on `action`, and it should think before dropping `renewed`. When someone saves the same value after a `lapsed` activity, the feed records `renewed`, not `attested`, so that event shows the attestation being saved again.

```python
# Python
ended_automatically = activity.get("action") == "lapsed"
```